**`--debug` and permission rule warnings in Claude Code**

The `--debug` flag makes Claude Code capture its debug log at `~/.claude/debug/<session-id>.txt`. It is the way to read two permission rule warnings, "matches no known tool" (an unrecognized tool name) and "is not matched by file permission checks" (a path rule that is never consulted), in a background session or in a run with `--output-format json` or `stream-json`. In those cases Claude Code writes the warnings to the debug log and not to stderr.